**System content mid-conversation and in streams (Python SDK)**

Placing system blocks in the middle of a conversation became supported in the Anthropic Python SDK on 2026-05-28. That release, version 0.105.0, also allowed custom caps on file size and exposed a details field for output tokens, `usage.output_tokens_details`. Streaming events for system messages followed on 2026-06-24 in version 0.112.0, under the event name `system.message`.